Chart selection advice, Python plotting patterns for matplotlib, seaborn and plotly, design principles and accessibility considerations are gathered in one skill that Anthropic publishes on GitHub. That skill is named data-visualization. It ships inside the Data Analyst plugin (`data`) of the anthropics/knowledge-work-plugins repository, a plugin designed primarily for Cowork, Anthropic's agentic desktop application, which also works in Claude Code.